During a trial run that blocks nothing, an e-learning company's developer sees his screening server time out repeatedly. He searches the organization's audit log for the individual Claude requests affected and finds none.

This is expected with Inference hooks for Claude Enterprise, where an AI security server returns verdicts on requests. A request that proceeded without a verdict is written to the Activity Feed only while **Enforce verdicts** is on and **Mode** is **Allow the request**. His trial uses **Shadow mode**, in which a deny blocks nothing. Under that mode, and under **Block the request**, failed requests aren't recorded individually.

If he moves to **Allow the request**, each such record carries one of three reasons: `endpoint_timeout`, `endpoint_error` for any other problem calling the server, or `internal_error` for a failure on Anthropic's side. For now, **Recent errors** on the Inference hooks settings page lists the 10 most recent failures.